**Per-token price versus per-task cost on the Claude API**

Per-token price is what a Claude model charges for each token, and it is a different number from per-task cost, which is what finishing one whole job costs end to end. The two can point in opposite directions. A more capable Claude model that completes a task in fewer turns can be cheaper overall, and the same holds for a newer model. Comparing models on the Claude API therefore means measuring cost per task and not only reading token rates.